**Q: Total beginner here. What do I need to do on the GitHub side before a Claude project can work on my code?**

A Claude project is one ongoing conversation where Claude starts a thread for each task. Projects are in public beta on Pro, Max, Ultra, Team, and Enterprise plans. GitHub access takes three steps:

1. **Connect your GitHub account.** If you haven't used claude.ai/code before, your first visit walks you through it.
2. **Install the Claude GitHub App** from github.com/apps/claude and grant it the repositories the project will use. For a repository owned by a GitHub organization, only an organization owner can complete the install.
3. **Authorize SSO** for any GitHub organization that enforces SAML SSO: sign in to it with SSO on GitHub, then reconnect GitHub.